**Reserving a test runner for one account**

Rafael looks after a CI machine at a large retailer where many engineers use Claude Code. The machine is signed in to Claude for automation and also hosts a test runner, and he wants it to serve the automation account's sessions rather than his colleagues'.

The runner flag `--lock-to-account <email>` covers this in a Claude Code self-hosted environment, where cloud sessions run on a runner image the team maintains (public beta on Team and Enterprise plans). Rafael passes the flag when he starts the test runner on the CI host, together with `SELF_HOSTED_RUNNER_ENVIRONMENT_SECRET=$ENVIRONMENT_SECRET`, the secret that registers the runner into the environment. The email address should be the one that `claude -p` is signed in with. The lock keeps other people's sessions away from that host's Claude sign-ins.